"Prove" is the name of Days 31–60 in the 90-day pilot roadmap from Anthropic's Enterprise AI Transformation Guide for Life Sciences. In this phase the AI pilot goes live inside actual studies and submissions rather than sandboxes, and every output receives human review. Teams track metrics weekly, reviewing adoption, efficiency and quality numbers as they come in so that they catch friction while there is still time to fix it.